**Q: The Unpaid Intern plugin has a piece that's also called unpaid-intern. What does that part do?**

The unpaid-intern component, included in the Unpaid Intern plugin on the Claude marketplace, runs what the listing calls a portable second brain for knowledge work. It has two parts. The first is a plain-file workspace that holds projects, decisions, follow-ups and meeting notes. The second is optional live reads of work tools such as mail, chat, calendar and tracker. Those reads are not required, which fits the listing's statement that the plugin works anywhere from fully connected to chat only, depending on what the user's company allows.